The beta tool runner, which automates Claude's tool-calling loop, ships in seven SDKs: Python, TypeScript, Java, Go, Ruby, PHP and C#. Each of the seven can also convert the tools of an MCP server into runner tools, meaning tools that the runner executes during its loop, so you should not write that bridge by hand. Rust is not on the list. A tool-using Claude agent in Rust uses the manual agentic loop, in which your code sends requests, runs tools and returns results.